A security engineer at a logistics company spends Friday afternoons asking team leads to copy their Claude conversations and uploaded files into a shared folder. It is slow work, and she suspects she misses a lot. What she wants is a script that collects everything on its own.

The Claude Compliance API is built for this. It lets an organization programmatically pull three kinds of data: activity feed events, chat data, and file content. The data comes from across all of the organization's Claude deployments. Her company is on the Enterprise plan, so it qualifies; the API is also available to Claude Platform customers in Claude chats. First, the organization's Primary Owner enables it from Organization settings > API. A key is then created on that page, and her script can start pulling data. Endpoints and reference material are on Claude Platform Docs.